Account-bound thinking is a rule for the thinking blocks, which hold the model's reasoning, produced by Claude Fable 5.2 and Claude Mythos 5.2. Such a block works only in the account that produced it or in an account linked to that one. If any other account sends the block, the API drops it before it reaches the model. The request itself still succeeds.